**I need the same sales query run for five regions. Can Claude loop over my tool rather than asking for each region separately?**

Yes, using programmatic tool calling on the Claude API, which needs the code execution tool at version `code_execution_20260120` or later. Claude can write Python that awaits your tool, here `query_database`, passing its arguments as a dict. It parses the returned JSON, totals each region and prints just the conclusion:

```python
regions = ["West", "East", "Central", "North", "South"]
results = {}
for region in regions:
    rows = json.loads(await query_database({"sql": f"<sql for {region}>"}))
    results[region] = sum(row["revenue"] for row in rows)

# Process results programmatically
top_region = max(results.items(), key=lambda item: item[1])
print(f"Top region: {top_region[0]} with ${top_region[1]:,} in revenue")
```